# Design note: storing Resumable Messages tokens

**Context.** Our service calls the Claude Messages API with the Resumable Messages beta (header `resumption-2026-10-08`). When a turn stops early, one worker saves the resumption token, the value needed to continue the turn, and another worker sends the resuming request.

**Storage type.** A token has no fixed length, because it grows with the incomplete block, the content block that was unfinished at the stop. We won't place it in a database column or a header that has a size limit. It also counts toward the request size limit when we send it back.

**Expiry.** We record the time of the response that returned each token. An ordinary resumption token expires 24 hours after that response. An `available_on_other_model` token expires after 5 minutes, so those jobs skip the normal queue.

**Routing.** A token is usable only by the organization and workspace that received it, so both workers run in the same workspace. An `available_on_other_model` token is bound to the platform as well, so we store the platform with it. For our Amazon Bedrock traffic, the AWS account stands in for the organization and workspace, and we route by account.

**Request body.** We save the original body as raw text instead of as a parsed structure. Some databases and JSON libraries reorder keys, and the keys in `tools` and `output_config` must keep their order. A reordered body can make the resuming request return `resumption_request_changed`.